**Decision Guide: Matching a Need to a MeisterTask Capability**

MeisterTask's listing in the Claude marketplace names several jobs that an AI assistant can do through the MeisterTask MCP server, the connector between the assistant and a MeisterTask workspace. Each one applies once the server has been authorized, and each description below is the listing's own claim.

**If you have a brief or a goal but no project structure yet,** ask the assistant to plan the project. It can build the structure by creating sections and tasks, which the listing says happens "in seconds."

**If you need background in the middle of a conversation,** ask it to search. The search reaches across tasks, projects, and notes, and brings the relevant context into the conversation.

**If a meeting has just ended,** have the assistant save the record as MeisterTask Notes. Action items from the meeting are automatically converted into assigned tasks.

**If the team's documentation has fallen behind the work,** the assistant can read Notes and edit them to bring them up to date.

**If it is time for a daily standup or a weekly review,** the assistant can run it by summarizing three kinds of work across your projects: what is overdue, what is due, and what was recently completed.

**If you are unsure where to begin,** look at the template skills and pre-built workflows that the listing offers. They target the most common MeisterTask use cases, from project kickoff through task breakdown.